**Q: I'm a designer with a static mockup, and I'd like something clickable. Do I have to describe the whole layout to Claude Code in words?**

No, you give Claude Code the image itself. There are three ways to supply it: paste it, drag it in, or @-mention the mockup image. Do that first, then send this prompt from the Claude Code prompt library:

```
here is a mockup. build a working prototype I can click through, matching the layout and states shown
```

The wording asks for a working prototype rather than a static copy, and it tells Claude Code to match both the layout and the states that appear in your mockup. The prompt is a starting point, so adjust it to what you want from the prototype.